**Letting drawings load libraries, map data, and fonts in Claude Desktop on 3P**

A chart or diagram that Claude draws in Claude Desktop on third-party (3P) has no network access in versions before 20.3155.0. Starting with that version, it may fetch fonts, map data, and code libraries from `fonts.googleapis.com`, `fonts.gstatic.com`, `esm.sh`, `unpkg.com`, `cdn.jsdelivr.net`, and `cdnjs.cloudflare.com`. Apart from two special cases (no list at all, and `disableNonessentialServices` set to `true`), every site has to pass two checks. One is the organization's perimeter firewall. The other is a non-object entry that allows the site, such as `"*"`, in `allowedEgressHosts`.